Active-profile cleanup in Claude Platform's `ant` CLI undoes one effect of an admin sign-in for the Admin API, which makes the admin profile active. With another profile available, switch back to the one that `ant profile list` marked with an asterisk before you signed in. With no other profile, log out of everything, which revokes the tokens on the server and removes every profile and credential.

```bash
# Another profile exists, and it was default
ant profile activate default

# No other profile exists
ant auth logout --all
```